**Contribution process for the Zoom plugin**

The Zoom plugin's contribution process, described in `partner-built/zoom-plugin/CONTRIBUTING.md` of anthropics/knowledge-work-plugins, has two tracks. Small changes such as typos and clarifications take three steps: fork the repository, make the change, and submit a pull request with a clear description. Larger changes such as new use cases or skills take five: open an issue first to discuss the proposal, fork the repository, create a feature branch, follow the skill format guidelines, and submit a pull request.